The `.claude/agents/` and `~/.claude/agents/` directories, which hold project and user subagents in Claude Code, are scanned recursively. You can therefore sort subagent definitions into subfolders such as `agents/review/` or `agents/research/`. In these two scopes the subdirectory path has no effect on how a subagent is identified or invoked, because its identity comes only from the `name` field in the file's frontmatter.